**How accurate long MCP Inspector load tests are**

A load test in the MCP Inspector can run for any length of time without its memory growing without limit, because it keeps only 10,000 exact latencies for each kind of call (successful and failed) and sends later ones into a histogram. Short runs lose no precision. Longer ones accept an error of at most 1% in their percentiles, while the minimum, maximum and average (`min`, `max`, `mean`) never become approximate. The values affected by the histogram are the nearest-rank percentiles `p50`, `p90`, `p95`, `p99` and `p999`, the last being the 99.9th.